**Checking a `503` before you wait**

The status code alone doesn't tell you whether a failed Linked billing refresh (Claude Platform OAuth, beta) left the customer's refresh token untouched. With a `503` from `auth.claude.com`, look for both a `retry-after` header and a top-level `"type": "error"` in the body. With only one or neither, assume the refresh might have gone through, as for any other `5xx`. With both, nothing was revoked: pause for at least the stated time and resend. That response is called a `503` refusal. A `429` is equally safe, and you back off if it lacks the header.